**Note on the Legal Terms of the Claude 4 Invite Sweepstakes**

Entering the Claude 4 Invite Sweepstakes, the referral promotion that Anthropic, PBC ran for Claude.ai users in 2025, was itself an act of agreement. An entrant accepted the Official Rules and accepted that Anthropic's decisions were final in all matters. Three clauses shaped the legal relationship.

The privacy clause named two pieces of data, the entrant's email address and the referral link information. Anthropic used them to administer the contest, as set forth in its Privacy Policy.

The limitation of liability clause had entrants waive all right to, and hold Anthropic harmless from, any claim, liability, loss, damage or expense. Damage included punitive, incidental and consequential damages, and expense included attorneys' fees. The waiver covered whatever arose from participating in the sweepstakes or from accepting, using or misusing any prize. It came with an exception: some jurisdictions do not allow liability for incidental or consequential damages to be limited or excluded, so the clause may not apply to every entrant.

The choice of law clause determines which law applies and where a dispute is heard. The laws of the State of California govern the Official Rules, without giving effect to conflict of law principles. Disputes arising out of or relating to the rules are resolved exclusively in the state or federal courts located in San Francisco, California, and both the entrant and Anthropic submit to the personal and exclusive jurisdiction of those courts.